**Status 503 in a workspace with a customer-managed key**

Of the key errors a request can hit after setup of customer-managed encryption keys (CMEK), the one with status 503 says that Anthropic was unable to reach the workspace's key. A developer who sees it should send the request again. Repeated failures are a reason to confirm the key's availability in the key management service or to get in touch with Anthropic support. The name of this error is `cmek_key_unreachable`.